**Preparing an in-meeting Zoom App for publication**

An in-meeting Zoom App is one that appears within the Zoom meeting interface, such as a poll, game or collaboration tool. The partner-built Zoom plugin (repository anthropics/knowledge-work-plugins) gives builders of such apps an App Publishing Checklist of eight items, and they fall into three groups.

Four items concern security. Every response should carry OWASP security headers. HTTPS must be enforced, backed by a valid SSL certificate. OAuth should be implemented with PKCE. Finally, the domain allowlist must be configured.

Three items concern robustness. All SDK calls need error handling, the app needs a fallback UI for browser preview, and it should be tested on multiple screen sizes.

The eighth and last item is submission to the Zoom Marketplace.

The checklist connects to the order of skills the plugin uses for this kind of build, which is `zoom-apps-sdk` --> `oauth` --> `zoom-rest-api`, with `zoom-rest-api` marked optional. The requirement for error handling on SDK calls concerns the work covered by `zoom-apps-sdk`, and the PKCE requirement concerns the authentication work covered by `oauth`.

The Marketplace also appears earlier in the process than the final submission. According to the plugin's in-meeting apps guide, the values for the environment variables `ZOOM_APP_CLIENT_ID` and `ZOOM_APP_CLIENT_SECRET` come from the Marketplace App Credentials, so a developer draws on the Marketplace when configuring the app and returns to it when submitting.